Priya runs staff enablement at a design agency. Colleagues keep asking her to approve the shared skills they have built for Claude, but the page listing those requests shows her no way to approve anything and no menu for adding items.

Her agency is on the Claude Enterprise plan, and her custom role has the Libraries admin permission at "Can view." In Organization settings, the Plugins & skills page and the Connectors page both require Libraries at View or Manage. With View, Plugins & skills is read-only: it has no Add menu, no availability settings, and no approving or denying of publish requests.

An Owner, a Primary Owner, or a custom role with Identity & Access at "Can manage" can open Organization settings > Roles and set Libraries to "Can manage" on the role's Permissions tab. Admin permissions apply only to members whose role is set to "Custom."